Tool use lets a Claude customer service agent both read data and act on it. Looking up customer information and retrieving order details are examples of reading, and canceling an order on behalf of the customer is an example of acting. The live data that tools supply is integrated into Claude's responses, which makes the customer experience more personalized and efficient.